An amateur astronomy club's treasurer knows some Python and wants a script that answers members' stargazing questions. His first goal is the smallest call that gets a reply, followed by a way to handle "and what about next month?" follow-ups.

One method of the Python SDK for the Claude Messages API covers both. A single-turn request names a `model`, sets `max_tokens`, and lists one `user` message:

```python
import anthropic

message = anthropic.Anthropic().messages.create(
    model="claude-opus-5-6",
    max_tokens=1024,
    messages=[{"role": "user", "content": "Hello, Claude"}],
)
print(message)
```

A follow-up uses the identical call with a longer `messages` list. The API is stateless by default, so the earlier `user` and `assistant` turns are included ahead of the new question:

```python
message = anthropic.Anthropic().messages.create(
    model="claude-opus-5-6",
    max_tokens=1024,
    messages=[
        {"role": "user", "content": "Hello, Claude"},
        {"role": "assistant", "content": "Hello!"},
        {"role": "user", "content": "How do I spot Jupiter?"},
    ],
)
```